**The `--replace` flag of `install-agent-sandbox.sh`**

`--replace` puts the script's Agent Sandbox controller version, used for self-hosted Claude Managed Agents sandboxes on non-GKE clusters, in place of one installed with the script or `kubectl apply`. It also finishes a first run that stopped part way. The flag installs without looking, even over a newer release or beside a controller in another namespace, so look first:

```sh
kubectl --context CONTEXT get deployments --all-namespaces
```

Then dry-run the manifest and check that it still serves every API version that other applications use. Change a controller managed by Helm or another tool with that tool alone.